# From Brief to Maintained Battlecard: A Timeline

This sequence follows the competitive-brief skill in Anthropic's marketing plugin, found in the GitHub repository anthropics/knowledge-work-plugins. The skill is triggered by `/competitive-brief` or by a request for a competitive analysis, competitor research or a market comparison.

**At delivery.** The skill instructs Claude to present the full competitive brief with clear formatting. It also calls for noting the date of the research, so that the user knows how fresh the data is.

**Right after the brief.** Claude is told to ask "Would you like me to:" and to offer four options:

- "Create a battlecard for your sales team based on this analysis?"
- "Draft messaging that exploits the positioning gaps identified?"
- "Dive deeper into any specific competitor?"
- "Set up a competitive monitoring plan?"

**If the user chooses the battlecard.** The skill defines this as a one-page reference for sales and marketing teams. Its format runs through Header, Quick Overview, Their Pitch, Strengths, Weaknesses, Our Differentiators, Objection Handling, Landmines to Set, Landmines to Defuse and Win/Loss Themes, and it comes with maintenance guidance.

**After a major competitor announcement.** The maintenance guidance says to update the card immediately.

**Every quarter, at minimum.** The card is reviewed and updated at least this often.

**Over the life of the card.** Two further tasks appear in the guidance without a set schedule: incorporating win/loss feedback from the sales team, and tracking which objection-handling responses are most effective.